DoorDash set up a special procurement and review process for AI tools, working closely with its IT security teams. Co-founder Andy Fang described the arrangement to Boris Cherny of Anthropic in an Office Hours conversation, when asked how the company first introduced Claude Code. His reason was pace: the industry and the landscape were moving so fast that DoorDash wanted people to get access to the tools "pretty much right away."